**Old images dropped by a size cap**

After many screenshots, a harness removes the oldest ones to respect its own media cap. Those images sat in messages that Claude Sonnet 5.5 had already received, and under preserved thinking an edit to an earlier turn invalidates every `thinking` block after it. Trimming old tool results, keeping only the last N turns, sliding a window, summarizing on the client and shrinking history after a context-length error alter sent messages too. A Claude API audit groups them all under history management.